Results consumed by the `trade-study-report` skill in the Claude for Manufacturing plugin come from an analysis tool or a person who has evaluated each design variant. Tracing back one more step, the variants themselves and the manifest that describes them are produced by design-space-explore. That skill stops at generation and handoff, and running the analysis is outside what it does.